A computational biologist ran coding sessions from her laptop against the institute's compute server and attached several data files along the way. The project is finished, and she wants to clear out the records. She cleans up the server and assumes that the job is done.

She used SSH remote sessions in Claude Desktop on third-party (3P), and their data is on two machines:

- **Remote host**: transcripts are in `~/.claude/projects/` and attached files are in `~/.claude/uploads/`, both in the SSH user's home directory.
- **Her laptop**: Claude Desktop copies the transcripts into folders in `~/.claude/projects/` whose names start with `ssh-`.

To remove the transcripts, she deletes them in both places. On the laptop, she should target the `ssh-` folders, because Claude Code in the terminal and standard Claude Desktop also keep their transcripts in `~/.claude/projects/`.